**Where trace settings and trace delivery status appear**

Trace settings and trace delivery status sit in two separate places on a telemetry destination listed by the Claude API. The last error, its time and the time of the last success are in `last_error`, `last_error_at` and `last_success_at`, all under `delivery_health.traces`. The settings are `content_mode` (for example `"metadata_only"`), `enabled`, `endpoint_url` and `max_content_bytes`, all under the destination's own `traces` object. Both objects appear in the example response of the beta endpoint `GET /v1/organizations/telemetry_destinations`.